Rhea took over platform administration at a logistics company, and her predecessor left a spreadsheet of the keys the team had registered with Anthropic. Half the rows have no dates, and she doubts the sheet is complete. She wants the real inventory from the system itself.

The Claude API has an endpoint for this, called List External Keys. A `GET` request to `/v1/organizations/external_keys` lists the external key configs in the caller's organization, so the result reflects the organization whose credentials make the call:

```bash
curl https://api.anthropic.com/v1/organizations/external_keys \
    -H 'anthropic-version: 2026-10-21' \
    -H "Authorization: Bearer $ANTHROPIC_API_KEY"
```

The configs arrive in the `data` array. If the response's `next_page` value is not null, more configs remain, and Rhea passes that value as `?page=` to continue before she compares the list with the spreadsheet.